**Keeping an MCP App's sandbox host from changing**

Claude serves each MCP App view from a sandbox host, a subdomain of `claudemcpcontent.com` such as `c3d80a4ed901ee05b21755a88273b4a4.claudemcpcontent.com`. A website that is embedded in the view and limits who may frame it has to name that exact host in its `frame-ancestors` header directive. That is impractical if the host is different from one conversation to the next, which is what happens when the server leaves one field unset. The field is `ui.domain`, and it belongs on the view's `ui://` resource.